**The four Claude Code settings scopes**

A scope in Claude Code is the set of people and projects that a saved setting applies to: only you, everyone in a project, or everyone in your organization. Claude Code reads settings from four files, and each has its own scope:

- User: `~/.claude/settings.json`
- Shared project: `.claude/settings.json`
- Project local: `.claude/settings.local.json`
- Managed: `managed-settings.json` and other managed sources

In these paths, `~/.claude` is in your home directory, while a bare `.claude` is inside your project. An organization can additionally deliver managed settings from the claude.ai console.